A chemistry lecturer copies applications from his old Mac to a replacement laptop. On the new machine the Claude Science icon appears crossed out, and opening it produces a macOS message that the application isn't supported. He suspects a damaged copy and goes looking for a fresh installer.

Either symptom means that this copy of the Claude Science desktop app is for the other kind of Mac and can't run on this one. A new download isn't an option, because the app is no longer offered for download. The desktop app has closed, with access ending on December 16, 2026 (January 8, 2027 for Enterprise), and Claude Science is now in Claude. Saved work isn't deleted when access ends, and he can add it to Claude at claude.ai/move-claude-science.